**The BusyCal plugin for Claude**

BusyCal is one of the plugins listed in the Claude marketplace, at claude.com/marketplace/plugins/busycal. Its listing sums up the purpose in one line: "Manage your calendars, events, tasks, and availability in BusyCal." The page carries an "Add to Claude" link.

All of the work runs through BusyCal on the user's Mac. According to the listing, a person using the plugin can search their events and tasks, check when they are available, look for free time, and create or update calendar items.

The plugin exposes these abilities as tools, which are named actions that Claude can call. There are 21 in total. Seven of them serve browsing and searching:

- `list_accounts`
- `list_calendars`
- `selected_items`
- `query_items`
- `query_events`
- `query_tasks`
- `open_item`

Search appears under three names in this group. One refers to events (`query_events`), one to tasks (`query_tasks`) and one to items in general (`query_items`).

A smaller group covers availability and free time. It has two members, `query_availability` and `find_next_available`, and they correspond to the two scheduling abilities in the listing's description: checking availability and finding free time.

The other twelve tools create, change or remove events and tasks.